"This account fits your ICP because..." is the kind of statement that account research should produce once the seller's ICP, or ideal customer profile, is known: findings get positioned against that profile. Call prep benefits in a parallel way, since talking points can center on the value of the user's own product instead of offering generic advice. Both uses of company context are set out in my-company-context.md, which belongs to the Common Room plugin in Anthropic's knowledge-work-plugins GitHub repository.